A team running Claude Sonnet 5.5 at `max` effort cannot also switch thinking off, and neither can one at `xhigh`, because that combination is a Claude API 400. Thinking can be turned off on this model only at effort `high` or lower, with no per-message effort change and no additional `thinking` fields. The setting is `thinking: {type: "between_tools"}`, and no other model accepts it. Where it is not allowed, leave `thinking` out. Keeping thinking on and reducing effort is the other option for Claude Sonnet 5.5.